Copying needed session files is a step to finish before an old self-hosted Claude Managed Agents release is started in a redeploy, not after. The startup itself can cost sessions their files, and only a Docker Compose deployment allows them to be recovered. The precaution depends on which version you're going back to: it applies when the old release is 0.16.x or earlier.